A test involving `customers.csv` failed, so Felix added a line telling the agent what to do with that file's email column. The test went green. The next day a sales colleague brought a file with missing phone numbers, and the same problem came back.

Felix is iterating on an Agent Skill, and the principle he needs is to generalize from feedback. A skill will be used across many different prompts, not just the test cases in its evals, so fixes should address the underlying issue broadly instead of adding narrow patches for specific examples. Here that means writing guidance on handling missing values in general. When Felix asks an LLM to propose changes to `SKILL.md` from his failed assertions, human feedback and execution transcripts, he should include this guideline in the prompt.